**If I install Claude for Outlook from the manifest file, doesn't it go to the whole company at once? I'd like to try it alone first.**

It goes only to the people you pick. After you upload the manifest in the Microsoft 365 Admin Center, you choose a deployment scope from four options: the entire organization, specific people, specific groups, or just yourself for testing. The last one fits your plan.

Once the scope is set, review the settings and select Finish deployment. One step remains after that: completing Microsoft Graph admin consent. This is the administrator's approval that lets Claude for Outlook features such as triage, search, and free/busy lookups read the mailbox, and granting it as an admin means users are not prompted individually.